A setup script at a game studio registers a new entry in the company's Anthropic organization with a hand-built POST request, then fires a GET at the same URL so that Kenji, who maintains it, can read the raw JSON and confirm the entry appeared. He would like typed results instead.

The URL in his script is `/v1/organizations/federation_issuers`, which the Anthropic TypeScript SDK exposes as the beta federation issuers resource. Two methods share that path. `create` sends the POST and returns a `BetaFederationIssuer`. `list` sends the GET and returns a `BetaFederationIssuersPageCursor`, the page type for a listing of issuers. Neither takes an ID as a first argument; each takes only a params object.

```ts
const issuer = await client.beta.organization.federation.issuers.create({ ...params });
const page = await client.beta.organization.federation.issuers.list({ ...listParams });
```

`client` is the SDK client, and `params` and `listParams` hold the request parameters.